**Can we choose the level of review that Anthropic's Code Review runs, and use a different one for a particular repo?**

Yes. The Claude Code 2.1.304 changelog added review levels to Code Review. There are three of them: Quick, Standard and Deep, with Standard as the default.

Owners make the choice. They pick one level for the organization, and they can also give individual repositories a level of their own. An Owner could, for example, leave the organization on Standard and set one repository to Deep and another to Quick.